**Q: We run Claude Desktop on Google Cloud's Agent Platform, no Enterprise Admin Console. Devices still pull files from Anthropic. What are they, and can we avoid it?**

They're the workspace and the Claude CLI. In a Claude Desktop on third-party (3P) deployment on Google Cloud's Agent Platform or Amazon Bedrock that doesn't use the Enterprise Admin Console, devices download both from Anthropic. With the standard installer, this download comes from `downloads.claude.ai` at session start and remains even after you turn off telemetry, updates, and the other switchable connections.

To avoid it, use the offline installer. Devices set up with the offline installer don't need this download.